A remote worker looking for a digital nomad visa can begin from income and see which countries that income reaches. Once one country is chosen, its documents and forms follow, worded as the government words them and arranged in the order to do them. This is how the Claude marketplace listing for the Basic Docs plugin describes the component named `basicdocs-digital-nomad-visa`. Basic Docs says it gives no legal advice and hands nothing in.